# Retrospective: What Went Wrong in a Claude API Cost Exercise

*An illustrative write-up for a team that tried to lower the Claude API bill of a document-processing agent.*

**Finding 1: testing produced charges that nobody expected.** An engineer ran the agent's eval once as a baseline and once more after each change. Each of those runs called the model, and each was billed as ordinary API spend. No one had agreed to the cost.
*Correction:* choose a control before the first run. Either every run gets explicit approval in advance with its expected cost, or one measurement budget is approved that covers the baseline and all validation passes.

**Finding 2: the forecast used old numbers.** The savings ceilings, meaning the upper bound on what each lever could save, were built from cache write rates and a batch discount copied out of an earlier planning note. Such values are accurate only as of when they were recorded.
*Correction:* confirm every multiplier on the Pricing page before computing a ceiling.

**Finding 3: a model change shipped as if it were housekeeping.** The agent was moved to a cheaper model and the effect on accuracy was never shown to the product owner. Model choice is a tradeoff lever, a change that exchanges intelligence for a lower bill.
*Correction:* present a tradeoff lever together with its measured quality cost, and apply it only after someone explicitly accepts that cost.

**Follow-up.** The model change is reverted and resubmitted as a proposal. Its validation pass is listed among the runs that need approval, because measuring the quality cost is itself billed.